**`export_destination` on artifact export activities**

`export_destination` tells where an export went. It belongs to the `claude_artifact_exported` activity in the Claude Compliance API activity feed (`GET /v1/compliance/activities`) and is always present. Its listed values are `device`, `google_drive`, `notion` and `unspecified`, and more may be added over time. The value `unspecified` has a specific meaning here: a Claude Docs document was served as a file or as Markdown to copy, so it may never have been saved anywhere.